Attribution follows the sign-in. When an engineer opens Claude Code using a Max subscription, the resulting activity belongs to the engineer's claude.ai organization, and the same holds for plans such as Pro, Team, and Enterprise. No choice of date or page size will surface that work in the Claude Code Analytics API, whose scope is Claude Code usage on the Claude API alone. OpenTelemetry export, which works on any plan, is one way to capture it.